`ConvertBitmapToBitmapSource` is a method in the WPF version of `ZoomSDKInterop.cs`, from the Zoom plugin's Video SDK Windows guide in Anthropic's knowledge-work-plugins repository. It returns null for a null bitmap. Otherwise it saves the Bitmap as PNG into a `MemoryStream`, resets `Position` to 0, loads the stream into a `BitmapImage` with `BitmapCacheOption.OnLoad`, and calls `Freeze()`.

```csharp
private BitmapSource ConvertBitmapToBitmapSource(Bitmap bitmap) {
    if (bitmap == null) return null;
    
    using (var memory = new MemoryStream()) {
        bitmap.Save(memory, System.Drawing.Imaging.ImageFormat.Png);
        memory.Position = 0;
        
        var bitmapImage = new BitmapImage();
        bitmapImage.BeginInit();
        bitmapImage.StreamSource = memory;
        bitmapImage.CacheOption = BitmapCacheOption.OnLoad;
        bitmapImage.EndInit();
        bitmapImage.Freeze();  // Make thread-safe for WPF
        
        return bitmapImage;
    }
}
```